**Q: I know I want dynamic filtering. Three 2026 versions of web fetch seem to have it, so how do I choose?**

All three let Claude write and run code that filters fetched content before it enters the context window, on Claude 4.6 and later models and Claude Mythos Preview. They differ in what else they bring:

- `web_fetch_20260209` provides dynamic filtering only.
- `web_fetch_20260309` provides dynamic filtering and cache bypass.
- `web_fetch_20260318`, the latest, adds response inclusion control for agentic workflows.

They share a data retention condition. Because they use dynamic filtering, none of the three is eligible by default for Legacy ZDR or EFS ZDR, where ZDR stands for Zero Data Retention. Microsoft Foundry deployments hosted on Azure support none of them.